Keeping Claude's reasoning summary apart from its answer in a streamed response comes down to one check on each incoming piece. Summary pieces have the type `thinking_delta` and are read from `delta.thinking`. Answer pieces have the type `text_delta` and are read from `delta.text`. Both kinds travel in `content_block_delta` events, so code branches on `delta.type`. This Python SDK loop, over a `stream` from `client.messages.stream(...)` with `display` set to `"summarized"`, collects them separately:

```python
summary, answer = "", ""
for event in stream:
    if event.type == "content_block_delta":
        if event.delta.type == "thinking_delta":
            summary += event.delta.thinking
        elif event.delta.type == "text_delta":
            answer += event.delta.text
```